**Q: I've customized a few Claude plugins before. For the Common Room one, which file explains the calendar integration and the way tools get referenced?**

Open `CONNECTORS.md`. The README of the partner-built Common Room plugin, in the anthropics/knowledge-work-plugins repository, points to that file under Customization, and it gives details on two things: the calendar connector and how tool references work. The calendar connector is the optional connection that enables automatic meeting lookup in the `call-prep` and `weekly-prep-brief` skills. User context is covered in separate files, with `references/me-context.md` describing the `Me` object and `references/my-company-context.md` describing company context.